**Q: Quick reference for AI fluency behaviors? I want a list, with things to try.**

Use "The 4 Ds of AI Fluency — Behavioral Indicators", a tutorial on Claude Academy. It lists in full the AI fluency behaviors cited in the Anthropic Education Report. The tutorial works as a quick reference: it shows what each behavior looks like and pairs that with specific tactics you can try in your day-to-day work. The four Ds in its title are Delegation, Description, Discernment, and Diligence, and you'll find it in the AI Fluency collection.